`node`, `ruby` and `python3` each resolve to a default version inside a Claude Managed Agents (beta) cloud sandbox, which is an isolated Linux container on Anthropic-managed infrastructure.

| Command | Default it runs | Also installed |
| --- | --- | --- |
| `node` | Node.js 22 | Node.js 24 |
| `ruby` | Ruby 3.3 | Ruby 3.1, 3.2 |
| `python3` | Python 3.11 | Python 3.10, 3.12, 3.13 |

The versions in the last column are on the machine too, but the plain command does not start them by default.